**Click path for the RS256 switch, for a runbook**

*Writing a runbook so whoever is on duty can move our Sign in with Claude app to RS256. What are the exact steps and prerequisites?*

List the prerequisite first: the person needs the Admin role in your Claude Console organization, so not everyone on duty may qualify. The steps are:

1. Go to the OAuth apps page, https://platform.claude.com/customers/oauth-apps, and open the app.
2. Select the **Settings** tab.
3. Set **ID token signing algorithm** to **RS256**.
4. Click **Save changes**.

Add a note that the switch takes effect within 2 minutes, and that ID tokens might use ES256 or RS256 until then. Sign in with Claude is in beta, so review the runbook if behavior changes.